Marco maintains deployment scripts on Windows and works in PowerShell. Every time he asks Claude Code to commit his changes, he pastes the same reminder at the end: "leave out the file with my access tokens." He wonders whether Claude Code says anything like that on its own.

It does, as of Claude Code 2.1.327 (November 17, 2026). That release improved commits on newer models and in PowerShell by telling Claude not to commit files that likely contain secrets. Marco's PowerShell commits fall within what the release covered.

The change was an instruction given to Claude, and it concerns files that likely hold secrets, so Marco still has reason to look at what each commit contains. To see whether his installation is at 2.1.327 or later, he runs `claude --version`.